**Our company is on Claude's Team plan. How do I get a public link for a chat so a contractor outside the company can read it?**

You can't make a public link on that plan. Public chat sharing isn't available to users on Claude's Team or Enterprise plans. Out of the box, you can share a chat only with other members of your own organization.

There is a path for your contractor, but it goes through your admin. An admin can allow members to invite specific people from outside the organization. Once that is allowed, you can invite the contractor as a specific person rather than posting a link that anyone could open.